**Precedent transactions table in the initiating-coverage skill**

The valuation-methodologies reference of the initiating-coverage skill, part of the equity-research plugin in Anthropic's anthropics/financial-services repository, lays out a table for analyzing precedent transactions, meaning past M&A deals for similar companies. Each deal takes one row, with columns for date, target, acquirer, deal value, EV/Revenue, EV/EBITDA, premium and rationale. EV stands for enterprise value. A final median row summarizes the two multiples and the premium. One illustrative row shows CompX bought by BuyerA in Q1'24 for $5.0B at 4.0x revenue, 14.0x EBITDA and a 35% premium, with market consolidation as the rationale.